A self-hosted Claude Managed Agents server on Docker Compose can end up sending requests to its own address when it should be reaching the Claude API. The cause is starting the stack from a shell where `ANTHROPIC_BASE_URL` and `ANTHROPIC_API_KEY` were exported to target the local server, because Compose hands those values on to the server. Working in two terminals prevents this: the exports and the `ant` CLI commands live in one, while every `docker compose` command, including `docker compose up`, runs in the other.